A 400 error greeted the developer of a plant-identification app when she tried to stop her agent from inventing its own helpers. She had switched the improvised helpers off before naming any approved ones.

In Claude Managed Agents (beta), those improvised helpers are inline agents: unsaved agents defined when work is handed out. Setting `"inline_agents": {"type": "disabled"}` under `subagents`, `workflows`, or both restricts that setting to its listed agents. A setting with inline agents off needs at least one entry in its own `predefined_agents` list, or the request fails with a 400 error. On an update, the server checks the settings as they stand after the update. This version passes:

```json
{
  "multiagent": {
    "type": "multiagent_20261001",
    "subagents": {
      "type": "enabled",
      "inline_agents": { "type": "disabled" },
      "predefined_agents": ["agent_01J8XkN5uT3vHpLqRfWdY2", { "type": "self" }]
    }
  }
}
```

Workflows here can still define inline agents. This type is not available on Amazon Bedrock.